**Q: I assumed an erasure request overrides a litigation hold, since it's the "right to be forgotten." Is that how Anthropic's compliance-check skill treats it?**

A: The compliance-check skill in Anthropic's Legal Productivity Plugin says the opposite: data subject to a legal hold cannot be deleted. A litigation hold is one of three organization-specific considerations the skill says to check before fulfilling a data subject request. The second is regulatory retention, since financial records, employment records and other categories may have mandatory retention periods. The third is third-party rights, because fulfilling the request might adversely affect the rights of others. The skill assists with legal workflows but does not provide legal advice.